During a conference launch, an events company's bot adds Claude to a speakers' Slack channel at the same moment that a colleague is changing that channel. The bot receives a `409`, saves the channel ID from the response, and later finds that the ID leads nowhere.

The Claude Tag API (beta, for Claude Enterprise organizations only) labels this case `slack_channel_set_up_settings_conflict`. Another change overlapped the setup request, so no setting was stored, apart from the reply mode exception that applies after a `409`. The overlapping change might have removed the channel or replaced it, which is why the value in `error.details.slack_channel_id` shouldn't be trusted for this code. The bot should discard that ID and, if the channel setup is still wanted, send the setup request again.